Claude Platform on AWS expresses Claude Managed Agents charges in Claude Consumption Units, a unit used for billing usage. Both parts of a session's cost, tokens and session runtime, convert to these units at the standard rate. Claude Models on Google Cloud (Anthropic managed) bills its usage in the same units. Amazon Bedrock is a different case: there AWS bills Managed Agents usage, and Anthropic's listed rates don't apply.